Every morning, Claude is scheduled to gather updates from Jira for Sofia, a construction project coordinator. Lately the task sits waiting or finishes without the Jira details, and her option to skip confirmations has disappeared.

Her company uses the Claude Enterprise plan, her role is set to "Custom," and her custom role has Jira at "Always ask." This connector permission level keeps tools available but makes members confirm each call, and it removes "Always allow" from their personal approval menu for those tools. Scheduled tasks in the cloud may wait for approval or finish without tools on "Always ask." Scheduled tasks on a member's computer, other than Claude Code routines, do the same once Claude Desktop is up to date.

To lift the limit, someone who manages roles can raise those tools to "Always allow" on the Connectors tab, provided the organization-wide tool policy allows it too.